Rafael administers a media company's Google Cloud project, where the team uses Claude through Google Cloud (Anthropic managed). A producer asks him to take one item out of a Managed Agents session, and he works from a shell with `gcloud` available.

The beta Delete Session Resource endpoint is reached there through `claude.googleapis.com`:

```bash
curl https://claude.googleapis.com/v1/projects/$ANTHROPIC_GOOGLE_CLOUD_PROJECT/locations/global/workspaces/$ANTHROPIC_GOOGLE_CLOUD_WORKSPACE_ID/invoke/v1/sessions/$SESSION_ID/resources/$RESOURCE_ID \
    -X DELETE \
    -H 'anthropic-version: 2026-10-21' \
    -H 'anthropic-beta: managed-agents-2026-04-01' \
    -H "Authorization: Bearer $(gcloud auth application-default print-access-token)"
```

The URL holds the project, the location `global` and the workspace ID, followed by `/invoke` and then the usual `/v1/sessions/.../resources/...` path. For authentication, Rafael sends the access token printed by `gcloud auth application-default print-access-token` as a Bearer token. The version and beta headers carry the same values as in the direct Claude API example.